The ppt-template-creator skill, part of the financial-analysis plugin in Anthropic's anthropics/financial-services GitHub repository, supplies a SKILL.md template for the PowerPoint template skills it generates. That template fills a slide title with python-pptx by looping over `slide.shapes`, testing each shape with `hasattr(shape, 'placeholder_format')`, and assigning `shape.text` on the shape whose `placeholder_format.type` equals 1, the value for TITLE.

```python
# Fill title
for shape in slide.shapes:
    if hasattr(shape, 'placeholder_format'):
        if shape.placeholder_format.type == 1:  # TITLE
            shape.text = "Slide Title"
```